Claude for Manufacturing, an Anthropic plugin for Claude, contains twelve skills arranged in six groups:

- **Core (3):** `data-consolidate`, `onboarding`, `custom-connector`
- **Sales (2):** `customer-inquiry-intake`, `quote-build`
- **Quality (2):** `ncr-writeup`, `root-cause-capa`
- **Supply chain (1):** `supplier-quote-request`
- **Operations (2):** `breakdown-diagnosis`, `daily-production-report`
- **Design (2):** `design-space-explore`, `trade-study-report`

Core is the largest group and Supply chain is the smallest. Users do not need to memorize the names, since describing the need lets the right skill pick it up.